Claude Haiku 5.5 has two price tiers, and the length of the prompt decides which one applies. For prompts under 100K tokens, Anthropic charges $0.10 per million input tokens and $0.50 per million output tokens. For prompts over 100K tokens, the rates are $0.50 per million input tokens and $2.50 per million output tokens. Input tokens are the text sent to the model, and output tokens are the text it generates.